Suppose an application sends Claude several Messages API requests about one contract PDF, each with a different question. Sending the PDF again with every call is avoidable: upload it a single time, keep the ID that comes back, and place that ID in the `file_id` field of a content block in each request. The Claude Platform feature that provides this upload-once, reference-many-times pattern is the Files API.